**A token arrives at an MCP server: whose is it?**

When a request reaches a Model Context Protocol (MCP) server with a token attached, the server has a question to settle: was this token issued for this server in particular? A token issued for some other service does not meet the requirement. Under version 2026-07-28 of the MCP authorization specification, servers MUST perform this verification, and token passthrough is explicitly forbidden. The name for the verification is token audience validation.